Improving a Claude-powered app round by round depends on reading actual transcripts rather than pattern-matching on summary statistics, so a single overall score is too little output from an eval. Each test case needs its own saved record: the whole conversation transcript, the `model` that produced it, the input, output and cache token counts held in `usage`, and the grade dict that holds the case's grades. This per-case capture is required of every eval run in `/claude-api hillclimb`.